**Resuming by an ID that matches no saved transcript**

Passing a session ID to Claude Code with `claude --resume <session-id>` works only if a saved transcript, the record of that session, matches the ID. When the lookup comes up empty, nothing is resumed and the process ends with exit code 1. The line printed just before the exit repeats the ID you supplied and reads `No conversation found with session ID: <session-id>`.